A summary that never arrives doesn't show up as an HTTP error in Claude's on-demand compaction, a beta feature using the `compact-2026-09-04` header. If the summarization call is cut off, calls a tool, is declined or returns no text, the status is still 200 and the response holds no blocks. None of these outcomes ends the conversation: keep the existing history, carry on, and request compaction again later. Code tells success from failure through `stop_reason`, which should be inspected ahead of any search for the `compaction` block.